The setup for a travel company's itinerary checker is finished: the developer has an agent and a cloud environment from earlier steps. Now a booking has arrived, and he needs to begin an actual piece of work and keep a handle on it.

In Claude Managed Agents that step is creating a session, which brings together an existing agent and an environment. The TypeScript SDK call lives under `client.beta`:

```typescript
const session = await client.beta.sessions.create(
  {
    agent: { type: "agent", id: agent.id, version: agent.version },
    environment_id: environment.id,
    async_tools: { type: "enabled" },
  },
);
console.log(session.id, session.status);
```

The `agent` field names the agent by ID and version, using the object returned by `agents.create`. `environment_id` takes the `env_...` ID from `environments.create`, and `async_tools` is set to `{ type: "enabled" }`. The returned session exposes `id` and `status`, which he can log beside the booking.